When only some passages of a long document bear on a task, a two-step request helps Claude concentrate on them and set the remainder aside. The prompt first has Claude pull out the pertinent passages and put them in `<quotes>` tags. It then asks for findings based on those passages, in a second tag such as `<info>`. The pattern works with current Claude models, among them Claude Haiku 4.5 and the Claude 4.6 and later models, and is known as grounding responses in quotes.